# Design note: what an `availableModels` allowlist does to plan mode and `default`

Claude Code's `availableModels` setting lists the models that users may select. Two aliases use a different model in plan mode than in execution, so an allowlist can block the model they would plan with. `opusplan` plans with `opus`, and `haiku` plans with Sonnet.

Consider this list:

```json
{
  "availableModels": ["sonnet", "claude-opus-4-6"]
}
```

**Anthropic API and Claude Platform on AWS.** Claude Code substitutes within the family.

- For `opusplan`, plan mode takes the newest allowed Opus, which here is Opus 4.6. The condition is that the default Sonnet version is also on the list. With no qualifying version, plan mode falls to Sonnet.
- For `haiku`, plan mode takes the newest allowed Sonnet, provided the `haiku` alias itself is allowed. With no qualifying version, plan mode uses Haiku.

**Amazon Bedrock, Google Cloud's Agent Platform, Microsoft Foundry, and Mantle.** If the user pinned the version that the list blocks, plan mode remains on the session's model.

**The `default` alias.** When managed settings enforce the allowlist, `default` can resolve to some other entry in `availableModels`. The allowlist is one of several inputs. An organization default model set by an admin replaces the account-type default on Claude Code v2.1.196 or later, after passing restriction checks. The alias can also resolve to the model recorded on the account or, under certain conditions, to the one in `ANTHROPIC_DEFAULT_MODEL`.